**Troubleshooting: a Go call to the Claude API returns a non-nil `err`**

*Symptom.* `client.Messages.New(ctx, params)` in the Claude API Go SDK fails, and it is unclear whether the API rejected the request or the network broke.

*First check: is it an API error?* Try to unwrap the error into the SDK's API error type, `*anthropic.Error`, and print its fields:

```go
var apierr *anthropic.Error
if errors.As(err, &apierr) {
    log.Println(apierr.StatusCode, apierr.RequestID, apierr.Type())
} else {
    log.Println("transport error:", err)
}
```

*If the `else` branch runs,* you are not looking at an API error response. The problem is in transport, for instance a `*net.OpError` wrapped inside a `*url.Error`. `apierr` has not been filled in, so there is no status code to read from it.

*If `errors.As` succeeds,* both `apierr.StatusCode` and `apierr.RequestID` are available, whichever API error occurred. Interpret the status as follows:

- **404:** the model ID or the resource is bad. Check the identifier you sent, because repeating the same request will not help.
- **429:** back off, then retry. The exception is a 429 caused by a monthly spend cap, which is not retryable.
- **Any other value:** record the status and request ID, and look at the error type.

*Reading the error type.* The type string names the error category. Go exposes it through a method, `apierr.Type()`. If you are adapting a snippet from another language, the spelling differs: Python, TypeScript, Ruby and PHP use a `.type` property, and Java calls `.errorType()`.